`previous_message_not_found` is a `cache_miss_reason` type in Claude API cache diagnostics. It means no stored fingerprint (the hashes and token-count estimates kept for comparison) exists for the supplied `previous_message_id`, and it is not evidence that the request changed. Typically the earlier request left out the `diagnostics` object, came from a different workspace, or was sent too long ago. Include `diagnostics` on every turn and keep consecutive turns close together in time.